Priya builds a mobile app for a tutoring company, and the embedded video calls keep failing for reasons she can't work out. She wants to ask Zoom for help without a long back-and-forth. The SDK logs and troubleshooting reference in the partner-built Zoom plugin for Claude, kept in the anthropics/knowledge-work-plugins GitHub repository, lists four things to include when contacting Zoom support about an SDK (software development kit) problem:

1. The SDK version.
2. The log files, attached.
3. A description of the steps to reproduce the problem.
4. The error codes.

The fourth item carries a warning: check whether 0 means success. The reference's error code table gives 0 as "Success (NOT error!)" on all platforms. Before Priya reports a 0 as the fault, she should confirm in the SDK docs that it is an error at all.